A team lead in finance watched engineers at her company get results from a command-line AI tool and tried to bring it to her own analysts, who froze at the blinking cursor. Joe Tustin, Principal Technologist for Applied AI at Cyera, ran into the same thing. When he joined, R&D staff at Cyera were the ones using Claude Code, and he began bringing it to non-R&D employees. He described the challenge as education: "how do you get non-technical people in the terminal?" They did come to understand where they were in a file directory, but they were scared to run commands and to connect to Snowflake through an API, all of which was new to them. Tustin said a toolbox that meets users where they are is incredibly important.